Two sisters starting a meal-planning app for caterers know they will argue over every new feature idea. They want a way to settle those arguments before they start.

Anthropic's Founder's Playbook for AI-native startups offers one as its antidote to scope creep, the sprawl of a product beyond its original boundaries. It is a written scope definition, created before building begins, that describes three things: what the product does, what it deliberately does not do, and the specific evidence from real users that would justify adding something new.

The document matters because, with agentic coding, each addition takes little effort and looks defensible. Writing the scope down moves the decision point away from "should we build this?" The test becomes whether a critical mass of users have said they can't get value from the product without it. The sisters would check each proposal against what caterers have actually told them.